**Seeing the newest messages first**

Unless a client asks otherwise, a response from `GET /v1/compliance/apps/chats/{claude_chat_id}/messages` in the Claude Compliance API lists messages oldest-first, which corresponds to the value `asc`. Reversing that, so the most recent messages lead the response, takes the value `desc`. Both values belong to the `order` query parameter of Get chat messages.